`Anthropic\RequestOptions` reaches every Anthropic PHP SDK middleware as a third argument, combining the client's options with those of the individual call. Declare `?RequestOptions $options = null` to read an option such as `fallbackState`. All middleware, and all retries of the request, share this one object, so treat it as read-only. The SDK fills the third parameter on every call, which means a callable that uses that position for something else needs rewriting.

```php
use Anthropic\RequestOptions;
use Psr\Http\Message\RequestInterface;
use Psr\Http\Message\ResponseInterface;

$middleware = function (
    RequestInterface $request,
    \Closure $next,
    ?RequestOptions $options = null,
): ResponseInterface {
    return $next($request);
};
```